**I just archived a helper agent that my scheduled agent uses. Nothing looks broken yet. Am I in the clear?**

The failure arrives with the next firing. In Claude Managed Agents scheduled deployments (beta, header `managed-agents-2026-04-01`), the first trigger after a subagent is archived records a failed run with `agent_archived_error` and pauses the deployment. Recover in this order:

1. Update the agent, removing or replacing the archived subagent.
2. Update the deployment with the same agent ID in `agent`. A deployment keeps its agent version when the agent changes, and this step moves it to the latest version.
3. Call `client.beta.deployments.unpause(id)`.

Archiving the deployment's own agent is a separate case with a harsher result: the deployment is archived permanently, and no run is recorded.